**Runbook: narrowing web access across a live system in Claude Managed Agents (beta)**

*Trigger:* a review finds that a research agent reads arbitrary webpages and search results while it can also write files. Text on a page could direct those writes. The remedy is to switch off `web_fetch` and `web_search`, or to restrict them to sites you operate or trust. Editing the agent alone leaves several places unchanged, so work through all four steps.

**Step 1: Update the agent.** Send the complete `tools` array (`Tools` in C# and Go). The update is a full replacement, and an entry you leave out is gone. Only sessions created afterward receive the change.

**Step 2: Repoint deployments.** Each deployment is pinned to one agent version. Move every one of them to the new version.

**Step 3: Update parent agents.** Another agent may name this one in the `predefined_agents` list under its `subagents` or `workflows`. That parent stays on the version it pinned until you update it as well.

**Step 4: Tighten existing sessions.** Update the tools on each session directly. The session has to be `idle` first, and this update also overwrites the entire `tools` array.

**Multiagent sessions need extra care.** When the session update puts new `allowed_domains` and `blocked_domains` lists on the web tools of the agent the session runs, every other agent in the session gets those lists too, beginning with its next turn. Which tools those other agents have enabled, and under which permission policies, stays as it was. If you chose to restrict sites, the session update therefore covers all agents. If you chose to turn the web tools off for one of the other agents, update that agent and start a new session.